**We have a TypeScript service and a PHP service on the Claude API. Both hand the assistant turn back to the tool runner to "consume" it, and both still delete files. Same bug?**

Same bug. In the TypeScript and PHP tool runners (beta), a `pushMessages` call that carries only the assistant turn leaves the tools running. Denying the calls takes two messages: the assistant message with the yielded message's content, then a user message holding a `tool_result` for every call.

```typescript
runner.pushMessages({ role: "assistant", content: message.content }, { role: "user", content: toolResults })
```

```php
$runner->pushMessages(['role' => 'assistant', 'content' => $message->content], ['role' => 'user', 'content' => $toolResults])
```

Build the results list from all the calls in the message, not only the delete call, and limit the number of turns.